Eight groups make up the overview a Legal Builder Hub user is meant to see before changing anything: integrations, skill install defaults, QA strictness, update preferences, watched registries, installed starter pack, practice profile, and company / who you are. Each group comes with its current value summarized in one line. Producing this grouped map is a step that the `customize` skill (`/legal-builder-hub:customize`) in Anthropic's claude-for-legal repository assigns to Claude.